**One GitHub connection for approvals and recurring checks**

A team whose Slack channel is already connected to GitHub for chasing code approvals has no further setup to do before scheduling recurring checks on its repositories. Both jobs rely on one link, the channel's code connection to GitHub. In Claude Tag, the `@Claude` assistant in Slack, scheduled repository follow-ups simply reuse the connection that code approvals depend on.